# Vaults, tokens and placeholders

A hosted agent often has to act on outside services, and Claude Managed Agents handles the secrets for this in three ways depending on what is being accessed.

MCP servers use vault credentials. A vault is a store of credentials, and a developer may use an existing one or create one with `vaults.create()`. For each MCP server that the agent declares, the developer calls `vaults.credentials.create()`. An agent with GitHub and Linear servers therefore needs two credentials. The link between a credential and its server is the server's URL, and MCP credentials auto-refresh. Credentials are write-only: a value goes in and is not read back out.

Plain API keys use `environment_variable` credentials. If the agent calls a weather service from a script, the sandbox never holds the key itself. It holds a placeholder, and the platform substitutes the real value at egress, when the request leaves the sandbox.

Repository mounts use an `authorization_token`, one per mount. This token is distinct from the GitHub MCP server's credential. An agent that mounts a GitHub repo and also opens pull requests needs both: the token for the mount and a vault credential for the server.

A credential settles authentication, and reachability is a separate matter decided by the environment, the sandbox configuration. Under `limited` networking there are two ways to let an agent reach its declared MCP servers. One is `allow_mcp_servers: true`. The other is to list the domain of every MCP server in `allowed_hosts`, which for the agent above means both the GitHub server's domain and the Linear server's domain.